The Glossary is where Claude Platform collects vocabulary. Its scope is key terms and concepts, and it applies to two subjects: working with Claude, and working with language models. Readers can open it at https://platform.claude.com/docs/en/about-claude/glossary. It is the last of the five learning resources that the platform lists, after Quickstarts, Courses, the Claude Cookbook and the use case guides.